A single-build setup, in eval hill-climbing for a Claude-powered app, is one where the tuned prompt generates an artifact once per variant and every rep (a repeated eval run) reads that same build. Reps and their confidence intervals then describe only the noise of scoring one fixed artifact. The build's own run-to-run variance gets exactly one sample per variant, so none of the gates that the loop uses to judge a change can see it.